Agent Skills, the folders of instructions, scripts, and resources that Claude loads when needed, have four properties in Anthropic's description. They are composable: skills stack together, and Claude automatically identifies which are needed and coordinates their use. They are portable, using the same format across Claude apps, Claude Code, and the API. They are efficient, loading only what is needed, when it is needed. They are also powerful, since a skill can include executable code for tasks where traditional programming is more reliable than token generation.